An insurance portfolio manager, Helen, asks her junior colleague whether their Claude setup has functions for ratings, peers and issues, and what those functions are called. The colleague checks the Fitch Solutions plugin's listing in the Claude marketplace, which describes access to Fitch Ratings credit research and data, CreditSights intelligence and BMI risk analysis.

The names he needs fall among the plugin's eight tools that begin with `rdr-`:

```
rdr-ask-research
rdr-get-financial
rdr-get-krd
rdr-get-peers
rdr-get-ratings
rdr-get-entities
rdr-get-issues
rdr-get-research-list
```

Helen's three topics match `rdr-get-ratings`, `rdr-get-peers` and `rdr-get-issues` by name. Seven of the eight names use "get," and `rdr-ask-research` is the only one that uses "ask." He also notes that `rdr-get-financial` is singular, so he copies it exactly. The plugin's other ten tools begin with `cs-`.